**Our old helper shortens bulky tool outputs in earlier messages before each request. Now that the conversations include thinking blocks, is that still safe?**

It carries a risk. Editing earlier turns on the client side can invalidate the thinking blocks in every later assistant turn, so shortening one early tool output may affect thinking across the rest of the conversation.

Server-side context management avoids this: on Claude models with preserved thinking, it never invalidates thinking blocks. Claude API context editing (beta, header `context-management-2025-06-27`) works this way. You send the unmodified history, and the API clears the oldest tool results before the prompt reaches Claude. In Python, these arguments to `client.beta.messages.create` enable it:

```python
betas=["context-management-2025-06-27"],
context_management={"edits": [{"type": "clear_tool_uses_20250919"}]},
```